A real-estate developer named Ngozi wants her terminal assistant to tell agents how many listings a search found. So far she has been counting lines in the text that the listings server sends back, which breaks whenever the wording changes.

In the Python MCP (Model Context Protocol) SDK, 2.4.0 or higher, the result of `call_tool` has a `structured_content` attribute holding data the application can use directly, with no text parsing. A result may not have any, so the code should check before using it. The Python client in the MCP client tutorial (2026-07-28 version) tests whether the value is a list and, if it is, reports the number of items the tool returned. `final_text` is the list of lines later shown to the user.

```python
result = await self.client.call_tool(tool_use.name, tool_use.input)

if isinstance(result.structured_content, list):
    final_text.append(f"[{tool_use.name} returned {len(result.structured_content)} items]")
```